**What's this `.anthropic-memory-store` file under `/mnt/memory/` in my sandbox? Safe to delete?**

Leave it in place and unmodified. In a self-hosted Claude Managed Agents sandbox, every memory store directory contains a marker file named `.anthropic-memory-store`. `EnvironmentWorker`, the SDK worker (Python, TypeScript or Go) that downloads attached memory stores and syncs them with Anthropic, will not sync a directory if that marker is gone or has been altered. Deleting or editing it therefore stops syncing for that directory, so the agent's file changes there aren't uploaded and remote changes aren't written to disk. If a cleanup script runs in the sandbox during a session, make sure it skips this file.